**How can I tell whether context management actually did anything on my request?**

I turned on context management for my beta Messages API calls and I can't see whether anything got trimmed. Is there a record of it somewhere?

**Answer:** Look at `context_management` in the response from `POST /v1/messages` (beta). This field describes the context management strategies applied during the request, and it can be `null`, so check for that first. Inside it, `applied_edits` is an array with one entry for each edit that was applied. Every entry carries a `type` that tells you which kind of edit it was, and there are two possible values: `"clear_tool_uses_20250919"` for an edit that cleared tool uses, and `"clear_thinking_20251015"` for an edit that cleared thinking turns. Loop over the array and branch on `type` to see what was removed.